**Q: Do I have to hand the Aikido Security plugin a list of files to check? And is there a cap on how many it takes at once?**

No list is needed. The Aikido Security plugin for Claude Code automatically identifies the files that were generated or changed during your session and runs a full security scan on them. There is a cap: a scan covers up to 50 files per request. In those files the plugin looks for exposed secrets, Infrastructure-as-Code misconfigurations and SAST vulnerabilities, the kind found by static application security testing.